The beta namespace of the Python SDK, `client.beta`, is where agents for Claude Managed Agents are defined. This call builds a coding agent from four arguments:

```python
agent = client.beta.agents.create(
    name="Coding Assistant",
    model="claude-opus-5-6",
    system="You are a helpful coding agent.",
    tools=[
        {"type": "agent_toolset_20260401"},
    ],
)
```

`name` labels the agent for people, and `model` selects `claude-opus-5-6`, the newest Claude Opus model. `system` sets the persona, and `tools` grants the pre-built agent toolset. Claude Managed Agents has beta status.